A colleague had Claude analyze a records demand yesterday and is out today. Helen, a senior attorney covering for him at a hotel group, needs to find both the analysis and the original document.

The subpoena-triage skill, part of the litigation-legal plugin in Anthropic's claude-for-legal repository, puts both in one folder per item. It writes the triage to:

```
~/.claude/plugins/config/claude-for-legal/litigation-legal/inbound/[slug]/triage.md
```

It also copies or links the subpoena to:

```
~/.claude/plugins/config/claude-for-legal/litigation-legal/inbound/[slug]/incoming.[ext]
```

Here `[slug]` is the short name for the item, which can be set with `--slug=custom-slug` when the skill is run, and `[ext]` stands for the file extension. Helen opens the matching folder under `inbound/`, reads `triage.md` for the analysis, and checks it against the subpoena stored beside it.